Two groups at a game studio each built a bundle of Claude Code skills, and both happened to call one skill `hello`. Marcus, who wants to use both bundles, assumes he has to ask one group to rename theirs.

No renaming is necessary when the bundles are Claude Code plugins, meaning directories of components named by a `plugin.json` manifest. Every skill and agent that a plugin provides carries the plugin's name as a prefix. A `hello` skill inside a plugin called `my-plugin` is run like this:

```text
/my-plugin:hello
```

If the second group's plugin is called `art-tools`, its skill becomes `/art-tools:hello`. The prefix is what lets two plugins each supply a `hello` skill without colliding, so Marcus picks the one he wants by typing the plugin name before the colon.